**Listing only the direct children of a memory path**

Sometimes a Terraform configuration needs one level of a memory store rather than everything beneath a path. Passing `1` returns just the direct children of `path_prefix`, with anything deeper gathered into `memory_prefix` items. Leaving the value at its default of `0` returns all memories under the prefix. The argument that makes this choice is `depth`, on the `anthropic_beta_bedrock_memories` data source in the Anthropic Terraform provider.

```hcl
data "anthropic_beta_bedrock_memories" "children" {
  memory_store_id = "memstore_..."
  path_prefix     = "/notes/"
  depth           = 1 # 0 (default) lists every memory below the prefix
}
```